Two agents power a gardening newsletter: one gathers material from the web, and the other only formats drafts into a layout. The developer looked for an account-wide internet switch, found none in her plan, and considered building a proxy to treat the two jobs differently.

In Claude Managed Agents (beta), network access for a cloud sandbox, the isolated Linux container on Anthropic-managed infrastructure where an agent runs code, is set on each environment. There are two modes, `unrestricted` and `limited`.

Since the mode belongs to the environment, she can create two `cloud` environments and pick a mode for each job: for instance `unrestricted` for the research agent and `limited` for the formatter. Before choosing, she should confirm in the cloud environment networking setup what each mode allows and which default applies, so that each agent reaches what its task needs.